**Claude Code rejects one PDF as password protected and another as not valid. A colleague's error mentioned pdftotext, but mine only says to double press Esc. Different problems?**

Not necessarily, because the wording of Claude Code's PDF errors depends on the mode. Interactive sessions prompt you to double press Esc and try again. The non-interactive forms suggest a conversion tool instead:

```text
PDF is password protected. Try using a CLI tool to extract or convert the PDF.
The PDF file was not valid. Try converting it to text first (e.g., pdftotext).
```

For protected or invalid PDFs, remove the password or re-export the document from the application that created it, then try again.